An engineer at an online tutoring company describes a homework-help agent in repository files and creates it from her laptop with `ant apply`, the `ant` CLI command (version 1.30.0 added it) that creates and updates resources from files. When the CI pipeline runs the same command later, a second copy of the agent appears, and the first one stays as it was.

The missing piece is `claude-lock.json`. `ant apply` writes this lockfile, and it belongs in version control. With the lockfile committed, later runs update the same resources instead of creating new ones, whether they happen on a developer's machine or in CI.

```bash
ant apply
git add claude-lock.json
git commit -m "Commit ant apply lockfile"
```

This holds for the resource types that `ant apply` manages: agents, environments, skills, memory stores, and deployments.